Where a skill came from determines where it sits for a Claude Team or Enterprise user. One published to the organization or provisioned by the owner is installed from the directory, not enabled from the list, and falls under Organization skills. One a colleague sent remains off until you switch it on (some on Enterprise plans are already on) and appears in Shared with you. Anything you made or uploaded belongs to Personal skills. Together these form the three sections of the skills list.